**Q: Did anything about Claude Mythos surprise Booz Allen's engineers?**

Yes, according to Sahil Sanghvi, Vice President of AI Engineering at Booz Allen, which used Claude Mythos Preview through Anthropic's Project Glasswing. "Mythos was surprising in its ability to reason across boundaries rather than only identify isolated code issues," he said in an Anthropic article dated October 6, 2026. "It helped connect application behavior, configuration, identity, permissions, and deployment context into coherent security hypotheses." The work also moved from discovery to remediation faster than his team expected. The model helped draft fixes and assemble evidence for the engineers who owned the affected systems.